**Node and edge attributes in the Claude Cookbook knowledge graph**

Nodes in the Claude Cookbook knowledge graph guide's NetworkX graph `G` carry `type`, `description`, `source_docs` (a deduplicated list of documents mentioning the entity) and `mentions` (a count). Edges carry `predicate` and `source_doc`. The Python code adds an edge only if both endpoints resolve to canonical names and those names differ. In the lines below, `e` is a raw entity, `canonical` is its resolved name, `canonical_info` holds each canonical name's type, and `src` and `tgt` are the resolved endpoints of relation `r`.

```python
if canonical not in G:
    G.add_node(
        canonical,
        type=canonical_info[canonical]["type"],
        description=e["description"],
        source_docs=[],
        mentions=0,
    )
G.nodes[canonical]["source_docs"].append(e["source_doc"])
G.nodes[canonical]["mentions"] += 1

if src and tgt and src != tgt:
    G.add_edge(src, tgt, predicate=r["predicate"], source_doc=r["source_doc"])
```